**Can Claude manage watchlists and alerts in Scalable, or is the plugin read-only?**

The Scalable Capital plugin for Claude is not read-only. Its listing says you can "Manage watchlists, price alerts, portfolio groups and savings plans." Some of the plugin's tool names match these four areas directly: add_watchlist_item for watchlists, create_price_alert for price alerts, create_portfolio_group and add_portfolio_group_holdings for portfolio groups, and get_savings_plan_config for savings plans. These management features sit alongside the plugin's review features, which cover holdings, performance, cash and transactions, and its order preparation features.